**Months of production logs are the wrong place to price an eval**

Plenty of logged traffic can look like a sound basis for predicting what an eval of a Claude app will cost, and so can the median size of the dataset. Both commonly miss by a factor of two to four. Neither one captures how the eval itself behaves: which mode flags it sets, what state the cache is in, how many agentic turns each case takes, and how often calls are retried. A trial run on a few cases does capture those things, so the estimate comes solely from the `usage` recorded in that pilot.